A developer writing test fixtures for a Model Context Protocol (MCP) server needs to fake what a client sends back after running a generation on the server's behalf. His first mock returns a bare string of text, and he suspects that the real shape is richer.

The reply to an MCP Sampling request (`sampling/createMessage`) is an object with `role`, `content`, `model` and `stopReason`. A realistic fixture is:

```json
{
  "role": "assistant",
  "content": {
    "type": "text",
    "text": "The capital of France is Paris."
  },
  "model": "claude-3-sonnet-20240307",
  "stopReason": "endTurn"
}
```

The generated text sits in `content.text`, not at the top level. In protocol version `2026-07-28`, the client returns this object inside `inputResponses` on the retried request, so the mock belongs there. Sampling is deprecated as of that version, and existing servers SHOULD migrate to direct LLM provider APIs.